# Code review: a cleanup script for Amazon Bedrock memory stores

A teammate submitted this draft to archive a Claude Managed Agents memory store, a named container for agent memories, through the beta API on Amazon Bedrock:

```bash
curl https://bedrock.$AWS_REGION.amazonaws.com/anthropic/v1/memory_stores/$STORE_NAME/archive \
    -X POST \
    --user "$AWS_ACCESS_KEY_ID:$AWS_SECRET_ACCESS_KEY"
```

**Path parameter.** The draft inserts the store's name. The only path parameter is `memory_store_id`, a string with the store's ID in the form `memstore_...`. Swap the name for the ID.

**Signing.** The regional host and the `--user` key pair are right, but the reference request authenticates with AWS SigV4 signing. Add `--aws-sigv4 "aws:amz:$AWS_REGION:bedrock"`, and pass the session token in an `x-amz-security-token` header.

**Headers.** Neither `anthropic-version` (a string) nor `anthropic-beta` (an array of AnthropicBeta values) is marked as required. The reference request does send both, as `2026-10-21` and `managed-agents-2026-04-01`, and the revision follows it.

**Body.** Leaving out a request body is correct for this call.

**Reruns.** The author asked whether running the script twice on one store is a problem. An already archived store is returned unchanged, so the second run alters nothing. The first run is the one to guard, because archiving is permanent.

Revised version:

```bash
curl https://bedrock.$AWS_REGION.amazonaws.com/anthropic/v1/memory_stores/$MEMORY_STORE_ID/archive \
    -X POST \
    -H 'anthropic-version: 2026-10-21' \
    -H 'anthropic-beta: managed-agents-2026-04-01' \
    --aws-sigv4 "aws:amz:$AWS_REGION:bedrock" \
    --user "$AWS_ACCESS_KEY_ID:$AWS_SECRET_ACCESS_KEY" \
    -H "x-amz-security-token: $AWS_SESSION_TOKEN"
```